`science` is the `product` value for Claude Science on `GET /v1/organizations/analytics/usage`, the Claude API's beta endpoint for token usage by dimension. It appears in a row's `group.product` field when `product` is in `group_by[]`. The value may not capture the Claude Science plugin: use of that plugin in chat and Cowork can be reported under `chat`, `cowork` or `chat_cowork_unified` instead.